Two radio producers share an output folder on a podcast network's server. A Rust job saves show-notes files that Claude creates, naming each one after whatever the file was called when it came back. One morning a producer finds that her hand-edited notes have been replaced.

The call that fits is the Files API download in the Anthropic Rust SDK, reached through `client.files()`, but it needs a different destination. `save_to(path)` overwrites whatever already sits at `path`. If the path comes from the downloaded file's own name, the job has no say over which existing file gets replaced. The developer should choose the path in code and never reuse the file's name:

```rust
let path = "generated/episode-212-notes.txt";
client.files().download(file_id).await?.save_to(path).await?;
```

Here the job writes only to a folder and filename that the network reserved for generated output.